**Q: I practice alone. Will the claude-for-legal litigation setup drag me through corporate questions about boards and reserves?**

It's written not to. In the litigation-legal plugin, Anthropic's `/cold-start-interview` skill branches by role. A user with the role `solo` runs the Solo path and then also the Firm-associate path, while `in-house` and `firm-associate` users skip the Solo path. The skill frames solo practice around caseload, client expectations, retainer or contingency economics, and office management. It treats in-house concepts as not applying to a solo: ASC 450 reserves, board memos, outside-counsel oversight, and settlement-authority ladders up to a GC (general counsel). Suggested example documents include a prior demand letter, a retainer agreement and a client-update email.